**How to install Claude Cowork and prepare it for a first task**

Claude Cowork is a mode of the Claude desktop app in which you hand tasks to Claude. Getting it running is a one-time setup.

**Check the requirements.** You need three things: the Claude desktop app for macOS or Windows, a paid Claude subscription, and an internet connection that stays active throughout the session.

**Install it.**

1. Install the Claude desktop app.
2. Sign in. On a Team or Enterprise plan, your admin may need to enable Claude Cowork for your organization.
3. Switch into Claude Cowork mode from the desktop app.

**Do the first-time setup.** Anthropic's Claude Cowork product guide lists three things to do the first time you open Claude Cowork:

1. Connect your apps.
2. Review the permissions model.
3. Grant folder access. This step is optional.

**Choose where to set permissions.** You can adjust your preferred permissions model in two places, either for an individual chat or in your settings. One of the modes is named "Act without asking". The product guide states that even in that mode, Claude Cowork asks for confirmation before sensitive actions, and it gives downloads, deletions, and sharing changes as examples. Expect a confirmation request when a task reaches such an action, even if you selected that mode.